Fewer tokens on search-heavy Claude API requests come from discarding irrelevant results before the context window receives them. Claude Mythos Preview and models from Claude 4.6 onward do this by writing filter code and running it, a technique called dynamic filtering. It has a trade-off: web search versions that use it fall outside HIPAA readiness and two Zero Data Retention arrangements, Legacy ZDR and EFS ZDR, by default. The first web search tool version to include it is `web_search_20260209`.